Some event notifications from Anthropic reach a laundromat chain's machine-status app, and some are stopped at the firewall. The developer's workaround is to add each blocked address by hand as it shows up in the log, next to an existing rule for `160.79.104.0/21`.

That one rule is an incomplete allowlist for Anthropic's outbound traffic, the requests that Anthropic sends to customer systems. Each listed kind of traffic can come from either of two ranges. Webhooks, connectors and Git host traffic, among others, can also come from `153.61.216.0/21`, and file downloads can also come from `153.61.208.0/21`. A rule for `160.79.104.0/21` covers neither.

One extra rule replaces the hand-added entries, since `153.61.208.0/20` contains both smaller ranges:

```text
160.79.104.0/21
153.61.208.0/20
```

On Claude Platform on AWS and some other clouds and regions, some calls come from unlisted addresses that can change.